# Side by side: the three workspace scopes for federated tokens

Three of the values for a Workload Identity Federation rule's `oauth_scope` begin with `workspace:`. The scope decides which Claude API endpoints the access token minted under that rule can call.

| Scope | Endpoints covered |
| --- | --- |
| `workspace:inference` | Messages (including streaming and token counting), Models, and the OpenAI-compatible chat endpoint in the rule's workspace |
| `workspace:developer` | All non-administrative Claude API endpoints in the rule's workspace: Messages (including streaming and token counting), Models, Managed Agents and their sessions, Files, and Skills |
| `workspace:manage_tunnels` | The MCP tunnels API |

The first two overlap on Messages and Models. They differ in resource management. A chat backend that sends prompts, streams replies, and counts tokens fits `workspace:inference`, which is meant for workloads that only call Claude and never manage Files, Skills, or other resources. A service that uploads files or runs Managed Agents sessions needs `workspace:developer`, which matches the access that a workspace API key has in the same workspace.

The third scope serves a separate job. With `workspace:manage_tunnels`, a token can create, list, get, and archive tunnels, register and archive CA certificates, and reveal and rotate the tunnel token. When you create a rule from the create-tunnel modal window in the Claude Console, that window locks the scope to this value.

A mismatch shows up at request time. If the chat backend's `workspace:inference` token calls the Files API, the response is HTTP 403, as it is for any request to an endpoint outside the token's scope.